**Q: Which Claude model releases actually changed things for CRED's engineers?**

Two releases marked inflection points in adoption at CRED, the Indian fintech company, according to Anthropic's customer story. The first was Claude Sonnet 3.7, whose release significantly improved instruction handling and reasoning capabilities. The second was Claude Sonnet 4.0, whose launch delivered the performance CRED needed. The CRED team described the effect this way: "With Claude Sonnet 4.0's enhanced ability to follow instructions and act with precision, we've seen both broader adoption and deeper usage." So Claude Sonnet 3.7 brought a significant improvement, and Claude Sonnet 4.0 was the version that met CRED's performance needs.